The scheduler in an always-on agent is usually a background service that polls the timer store at a fixed interval, because a timer doesn't start a run (a period of agent work) on its own. On each pass, per Anthropic's guide "Building always-on agents," it finds timers that are due and updates them. A follow-up, a deadline the agent set for itself, is marked done. A schedule, a recurring task, has its due time moved to the next occurrence. The scheduler then adds an event to the event inbox and wakes the worker. It can be custom-built or a durable execution engine.